**The two subskills of the Prior Authorization Review Skill compared**

Anthropic's anthropics/healthcare GitHub repository contains `prior-auth-review-skill`, the Prior Authorization Review Skill, which splits a payer's review of a prior authorization request into two stages called subskills. They differ in listed duration, inputs and output.

| | Subskill 1 | Subskill 2 |
|---|---|---|
| Name | Intake & Assessment | Decision & Notification |
| Listed duration | 3-4 minutes | 1-2 minutes |
| Starting material | The request and outside lookups | The assessment from Subskill 1 |
| Output | `waypoints/assessment.json` (consolidated) | `waypoints/decision.json` and a provider notification letter |

Intake & Assessment is the longer stage and the one that queries outside systems. It relies on three MCP connectors, which are healthcare data servers that the skill requires. The provider's credentials are validated through the NPI MCP, and coverage policies are searched through the CMS Coverage MCP. ICD-10 diagnosis codes go to the ICD-10 MCP, where one batch call both validates them and retrieves their details. The skill runs those three data sources in parallel. Everything this stage concludes is consolidated into one file, `waypoints/assessment.json`.

Decision & Notification is the shorter stage and depends on that file. If it is invoked without `waypoints/assessment.json`, the skill tells the user to complete Subskill 1 first. Its two products are the final decision record, `waypoints/decision.json`, and the letter addressed to the provider.

The skill's README describes what it generates as draft recommendations, with the payer organization fully responsible for all final authorization decisions.